**Decision guide: filling in status, attempts and attack paths in `patches.json`**

The Security Lead agent of the Claude Security plugin for Claude Code writes one unit per selected finding into `patches.json`. These questions settle several of its fields.

**What does every unit need?** An `id` matching `^F[0-9]{1,9}$`, which is the sole report-derived value acted on; a `title` quoting the finding's title; and a `status` of `patch_written`, `declined` or `skipped_stale`.

**What number goes in `attempts`?**
- The generator was dispatched: 1.
- The unit went through the revision round: 2.
- The unit was declined because its workspace could not be opened: 0, the only case where 0 applies.
- The unit is `skipped_stale`: the field is ignored.

**Did the verifier name something in the pre-change code that defeats the exploit?** If so, the unit is declined as not confirmed and gets `confirmed: false`. Writing `true` is accepted and the value reaches `patches.jsonl`, though nothing is rendered from it. Otherwise the field is omitted.

**How is each attack path labeled?** A fresh `scan-researcher` reports the paths, and each is stored as `{kind, text}` under the researcher's label:
- `opened` when the change itself opens the path;
- `still_reachable` when the finding's exploit works by another route;
- `set_aside` when the path is pre-existing and unrelated to the finding.

One exception applies to those labels. A still-reachable path into other code that is reported beside `confirmed` false is written as `set_aside`.

**What if the researcher reported nothing?** A `patch_written` unit must still include `attack_paths`, set to `[]`. Other units include the field when any paths were reported.